A designer reviewing a billing settings screen sees the Claude logo followed by "Link your Claude organization" and asks two things: what is this control, and what rules cover the branding? For the branding, the answer sits at https://www.anthropic.com/legal/linked-billing-terms, the Linked Billing Beta Terms, which address use of Claude's name and logo there. As for the control, that phrase marks it as the Linked billing button of Claude Platform OAuth, prerelease software whose details may change during its beta.